An inventory-forecasting developer keeps an API key exported because his other scripts depend on it. To run one command under his browser sign-in, he unsets the key, runs the command and exports it again.

The latest version of the `ant` CLI makes that unnecessary. Passing `--profile` with the name of a profile, a stored sign-in, causes API requests to ignore both `ANTHROPIC_API_KEY` and `ANTHROPIC_AUTH_TOKEN`. This is how you use a profile while either variable is set.

```bash
ant --profile other-ws models list
```

Such requests also drop any `Authorization` or `X-Api-Key` line found in `ANTHROPIC_CUSTOM_HEADERS`. These rules hold unless a key or token is piped to the command.

Selecting the profile through `ANTHROPIC_PROFILE` wouldn't help him, because either credential variable takes precedence over a profile named that way.